Before touching any code, the developer of a job-interview rehearsal app on Claude Opus 5.5 wants one starting figure for lost reasoning, so that later fixes can be compared against it. Her draft uses the percentage of flagged requests.

Preserved thinking is measured in conversations instead. Claude Opus 5.5 binds each `thinking` block to the conversation before it, and one stale block fails on every later request, so request percentages overstate the damage. The baseline for a preserved-thinking migration is the share of conversations in the test slice (her set of captured sessions) that have a first break.

She replays the slice with `drop_block_probe.py`, whose per-conversation summary includes `first_break_turn`, and divides the broken conversations by the total. If 6 of 30 sessions break, the baseline is 20%. The figure is trustworthy only when the slice replays thinking on most turns.